**The `rollback-deploy` runbook in the worked example**

`rollback-deploy` is the pre-approved runbook that the Claude agent runs in the worked example of Claude Academy's AI-native SDLC playbook. A release at 13:52 sets a claim status panel's 60-second cache to zero. Every page view then reaches claims-core, a backend that allows 50 requests a second, and at 14:00 the 5xx rate is more than three standard deviations (3σ) above its mean. That tier holds the agent to two routes, a pull request or this runbook. A release went out minutes before the breach, so the agent runs the runbook, then writes its findings as `intent.md`.